The Shopify reference in social-content-engine, a skill in Anthropic's small-business plugin, tells Claude to read products and their variants and assigns each relevant Shopify field a job in the finished post. The `title` field feeds the headline slot and the caption subject. Design image slots come from `images[].src`. The value of `variants[].price` supplies the price in the caption or in a price slot. Both `tags` and `product_type` serve to group products into a theme.